Ravi built a pull request overview in Claude Code using a server listed in his project's `.mcp.json`, and the published page never picks up new pull requests. The page is an artifact, a web page published to claude.ai. Local MCP servers configured in Claude Code can supply data while Claude builds the page, but the published page can't call them. Live data requires an MCP connector from his claude.ai account, and he names the connector and the data in his prompt:

```text
Build a dashboard artifact of our open pull requests that pulls the live list through my GitHub connector when the page loads.
```

Connector calls from artifacts require Claude Code v2.1.209 or later and a Pro, Max, Ultra, Team, or Enterprise plan.